**Q: My gateway ID is `anthropic/claude-opus-4-8`, which I assumed counts as a custom name. So why does `CLAUDE_CODE_MAX_CONTEXT_TOKENS` do nothing?**

Claude Code doesn't treat that ID as unrecognized. An ID containing a Claude model name that Claude Code knows resolves to that model. This covers `anthropic/claude-opus-4-8`, `us.anthropic.claude-…-v1:0`, and the dated `claude-sonnet-4-5@20250929`. It also covers IDs with `[1m]`: `claude-opus-4-8[1m]` resolves to Opus 4.8 even when `CLAUDE_CODE_DISABLE_1M_CONTEXT` is set.

For an ID that resolves to a recognized model, `CLAUDE_CODE_MAX_CONTEXT_TOKENS`, which declares the context window Claude Code should assume, takes effect only when you also set `DISABLE_COMPACT`. Weigh that before using it, because `DISABLE_COMPACT` disables all compaction.